The operations manager of a fruit-growing company already runs the business on a cloud farm platform. He also uses Claude for everyday work and wonders whether it could act inside the farm system itself, so that he stops copying information between the two.

If his platform is AGRI, the answer is agri-mcp.tcit.cl, a connector listed in the Claude marketplace. AGRI is a cloud farm-management platform, and this connector lets Claude work directly inside the user's AGRI environment. Its listing describes its purpose as managing farm operations in six areas: labor tasks, harvest, irrigation, inventory, purchasing and cost reports. The manager finds the entry in the marketplace and uses its "Add to Claude" button. He needs an AGRI account, and Claude's actions through agri-mcp.tcit.cl run with the permissions of the user who is connected.